Sometimes no browser window appears while you are signing in to the Claude Code extension for VS Code. The chat panel displays a URL for this situation, so you can sign in at that address yourself. Doing so gives you an authorization code, which goes back into VS Code: paste it in, then finish by clicking **Continue**.